**Vendor questionnaire: does this gateway product support Claude's preserved thinking?**

Use these questions when evaluating a third-party gateway that will sit between your code and the Claude API. They matter for models with preserved thinking, including Claude Fable 5.2, Claude Opus 5.5 and Claude Sonnet 5.6. On those models, changing the system prompt, tools or an earlier message can invalidate later thinking, which fails the API's prefix check and can produce a 400 error.

**1. What does the product alter on outbound requests?**
Acceptable answer: the `anthropic-beta` header and `thinking.block_binding` reach the API unmodified, and every `role: "system"` message stays at the position where the customer placed it.

**2. Does it filter requests down to known fields?**
If yes, ask to see `thinking.block_binding` on the list, plus the `thinking-binding-controls-2026-08-01` beta among the permitted `anthropic-beta` values. A filter missing these leaves customers unable to choose `"drop_block"`, one of the two ways to deal with thinking in turns kept after a client-side summary or cut. The other is removing that thinking in your own code.

**3. When it recovers from a prefix-check 400 error for us, are we told?**
Acceptable answer: yes. A recovery does not clean up the customer's side. The change that caused the failure is still in the customer's conversation history, so the gateway should state that it recovered.

**4. How is it tested?**
Acceptable answer: with `prefix_mismatch_behavior` set to `"error"`. This value yields the error on all models with preserved thinking, which makes it the right setting for library, proxy and gateway test suites.